Comparing artifact creation in Chat, Claude Code and Cowork means splitting activity by the surface where artifacts were made. The Claude API's beta Get Artifact Activity endpoint labels those surfaces `chat`, `claude_code` and `cowork`, plus `chat_cowork_unified`, which works as a filter value solely where Chat and Cowork unified is available. All four are values of the `product` dimension on `GET /v1/organizations/analytics/artifacts`.

```text
group_by[]=product
```